**Null `first_id` and key rotation in an Activity Feed poller**

*Two worries about my Claude Compliance API poller: what do I do when `first_id` comes back null, and must I reset my cursor after rotating the key?*

Leave the cursor alone in both cases. A catch-up loop, which fetches Activity Feed records added since the last poll, overwrites its cursor only when `first_id` is not null:

```text
cursor = stored_cursor
loop:
  page = GET /v1/compliance/activities?before_id={cursor}&limit=5000
  store(page.data)
  if page.first_id is not null:
    cursor = page.first_id
  if not page.has_more: break
persist(cursor)
```

Each pass stores the page's data, advances the cursor when it can, and exits once `has_more` is false. The cursor is written to durable storage after the loop ends. Saved cursors survive key rotation, so the new key continues from the stored value.